**How long the old copy lasts after a move**

Ravi, a technical writer on a Team plan, tidied up by relocating one claude.ai chat and one Claude Code cloud session into his documentation effort. He has been treating the old copies as permanent backups.

They may not last. He used **Move to project** in Claude Code Projects (public beta), which starts a thread, a separate session in the project, from a copy and archives the original. The archived chat or cloud session is deleted automatically, 14 days after the move at the earliest, while the thread stays in the project. Some originals aren't deleted automatically, including anything moved before he first saw a 14-day notice in the move dialog.

For the chat, Ravi can't stop the 14-day deletion. To keep the cloud session, he unarchives the original within 14 days of the move. Enterprise plans don't have **Move to project**.